**How do I stop re-explaining my nonprofit to Claude every time I need a draft?**

Anthropic's webinar "Claude for Nonprofits: A Staff Guide to Making Claude Useful on Day One" lists this first among the things it teaches. The session shows nonprofit staff how to tell Claude two things once: where their things live and how their organization writes. The stated aim is that the next draft "starts from your context instead of a blank page." The webinar also explains what memory does and doesn't keep. It lasts 45 minutes and is available on demand.